Shared customers cut both ways in an acquisition, as S&P Global's tear-sheet skill sees it: they ease cross-selling but also raise the risk of channel conflict. For that reason the skill, published in anthropics/financial-services, has Claude check whether buyers of the target's products also purchase from the acquirer or its industry, identify those common relationships by name, and spell out what they imply. This reasoning goes in the Customer Overlap bucket of Strategic Fit Analysis in the Corporate Development tear sheet.